**What day-to-day channel numbers does Windsor.ai for YouTube & Video give me?**

The Windsor.ai for YouTube & Video plugin for Claude reports a set of daily YouTube channel metrics: views, watch time, average view duration, likes, comments, shares, and both subscribers gained and subscribers lost. Gains and losses are reported as two metrics, so you can see people leaving as well as arriving. Alongside the daily figures, the plugin ranks a channel's top videos, and that ranking can be by views, by watch time or by engagement. It is made by Windsor.ai and is read-only.